Some Docker Compose stacks for self-hosted Claude Managed Agents use additional Compose files, a custom project name, or both. Before you roll back such a stack or re-enable its idle cleanup, describe it to your terminal. With additional files, name them all, not omitting the base `docker-compose.yml` or a `docker-compose.override.yml` if you have one, as in `export COMPOSE_FILE=docker-compose.yml:docker-compose.egress.yml`. The file list belongs in `COMPOSE_FILE`, and a custom project name is exported as `COMPOSE_PROJECT_NAME`.